Samuel is cleaning up after a hackathon and wants to retire a dozen experimental agents from a Go script. He typed `client.Beta.Agents.Delete`, and the compiler says that no such method exists.

The compiler is right. In Anthropic's Go SDK, the beta `client.Beta.Agents` service has an `Archive` method but no `Delete` method. `Archive` takes a context, the agent ID as a string, and an `anthropic.BetaAgentArchiveParams` body. It calls POST /v1/agents/{agent_id}/archive and returns `*anthropic.BetaManagedAgentsAgent` with an error.

```go
// body is an anthropic.BetaAgentArchiveParams
agent, err := client.Beta.Agents.Archive(ctx, agentID, body)
if err != nil {
	return err
}
```

Samuel loops over his twelve agent IDs and calls `Archive` for each. The returned type is the same one that `New`, `Get` and `Update` return for an agent.